**We approve MCP servers before our client uses them. If a server signals `list_changed` later on, has the security group settled what that means for the approval?**

Not yet. The Model Context Protocol (MCP) Security Interest Group tracks this under the name runtime drift, meaning tool, schema, or behavior changes that occur after a server has been approved. Its agenda item reads "Runtime drift: `list_changed` semantics after approval", the status is Open, and no champion is assigned. The wider question in the group's scope is whether such changes count as versioning, as grounds for re-approval, or as security events. To bring your experience to the discussion, join `#security-ig` on the MCP Contributors Discord.